**Append-only history and thinking block validity**

Append-only history means that new turns are added to the end of the `messages` array and earlier content stays as it was. Applications that build this array themselves should follow the practice on Claude Fable 5.2, where editing an earlier turn invalidates the thinking blocks after the change. Sending an invalid block back gets a 400 error, or the API drops it when `prefix_mismatch_behavior` is `"drop_block"`. Test such code against `claude-fable-5-2` and fix each `prefix_binding_mismatch` entry the test turns up.